Tomás, a tax lawyer, gets a message that his company will soon employ a salesperson in a country where it has no subsidiary. He asks what exactly is expected of him, and by when.

Anthropic's employment-legal plugin answers through its international-expansion skill, which lists tax counsel as always required before the first hire. It assigns tax counsel three jobs. The first is the permanent establishment (PE) risk analysis. The second is determining whether a legal entity is required for tax purposes. The third is advising on equity tax treatment in that jurisdiction.

The timing matters because the skill warns that roles such as sales, business development or account management may create a taxable permanent establishment in a country even before a legal entity exists. It treats this as a tax question rather than an employment question, and one that tax counsel must assess before the first hire.